Staying within token limits is the reason one step of Anthropic's protocol-writing skill for Claude confines itself to two sections, 6 and 7, on the study intervention and on discontinuation. Those two sections come to roughly 1,200 lines, and the step's checklist pairs the figure with the condition that the length be appropriate for complexity. The step in question is Step 3, Intervention Details, of the clinical-trial-protocol skill in the anthropics/healthcare GitHub repository.